**Blocking two kernel modules on a runner VM**

Locking a Claude Code runner's Linux VM to the self-hosted Agent Proxy (public beta) takes kernel settings as well as the nftables egress rule. Two kernel modules, `smc` and `rxrpc`, must not load. Pointing each module's `install` command at `/bin/false` in a modprobe config does that. The block has to be baked into the image or followed by a reboot before the runner starts. Run the following on the VM to create `/etc/modprobe.d/claude-runner.conf`:

```bash
printf 'install smc /bin/false\ninstall rxrpc /bin/false\n' | sudo tee /etc/modprobe.d/claude-runner.conf
```